A startup's operations lead wants to sign a vendor deal but admits that no attorney has looked at it, and she doesn't know how to find one.

When the user's role is recorded as Non-lawyer and there has been no attorney review, the vendor-agreement-review skill in Anthropic's claude-for-legal repository has Claude generate a 1-page brief to take to an attorney. It covers the counterparty, the contract value, the issues found and how they resolved, any risk the lawyer accepted, and what to ask the attorney before the envelope goes out.

For finding one, the skill points her to a professional regulator for a referral service: the state bar in the US, the SRA or Bar Standards Board in England & Wales, the Law Society in Scotland, NI, Ireland, Canada or Australia, or her jurisdiction's equivalent. The gate exists because signing binds the company to the whole agreement.